Reading the final answer is usually all that is left for an application after Claude uses a tool that Anthropic runs, because the work has finished before the response arrives. This does not hold when the loop has paused with `pause_turn`, or when the same turn calls a client tool as well; those are the main exceptions. The record of what ran and what came back appears in the Claude API response as `server_tool_use` blocks.